The minimum cacheable prefix is the shortest prompt prefix that Claude prompt caching will store, and its length depends on the model. A prefix below the minimum isn't cached even when it carries a `cache_control` marker. The Claude API raises no error in that case. The only sign is that the response reports no tokens written to the cache:

```json
"cache_creation_input_tokens": 0
```